First-try success in Claude Managed Agents (beta) is recorded with the number 0, not 1. If an agent's artifact meets the rubric of its outcome (the graded task) the first time the grader looks at it, the closing `span.outcome_evaluation_end` event shows `"result": "satisfied"` together with `"iteration": 0`. Counting starts at zero because the value is 0-indexed. The same `iteration` field, paired with `outcome_id`, is part of the payload of `span.outcome_evaluation_start`, the event that announces the grader has begun scoring.